At the end of each deploy, a dental-equipment distributor's Python job prints the number of a plugin's newest build. It currently requests the whole history and discards everything but the first row.

A single lookup does this in the Plugins API, which is limited to Claude Enterprise organizations. `GET /v1/organizations/plugins/{plugin_id}/versions/{version}` returns one version and requires an Enterprise Admin API key with `read:plugins`. `{version}` is a version ID or the literal `latest`, which stands for the version that the plugin's `latest_version_id` identifies at the time of the request.

```python
client = anthropic.Anthropic()

version = client.organization.plugins.versions.retrieve(
    "latest",
    plugin_id="plugin_01Hq3vX8kZcN2mB7pR4tY9wL",
)

print(f"id: {version.id}")
print(f"manifest_version: {version.manifest_version}")
```

Because `latest` is resolved per request, a later upload changes the answer. To refer to the same build again, the job keeps the returned `id`.